The `k12-lesson-plan-creation` skill in anthropics/k12-teacher-skills prescribes OpenSciEd (OSE) format and language when a teacher is OSE-confirmed, meaning the conversation signals use of that curriculum. Learning targets read "Students will figure out…" or "Students will use [SEP] to [DCI/CCC]" (science and engineering practice, disciplinary core idea, crosscutting concept). A driving question is posted and returned to at lesson close. Consensus model revision is the primary explanation-building move. A class tracking board or "what we know / what we're still figuring out" is updated each lesson, and Claim–Evidence–Reasoning (CER) is the formative writing structure.